**When to create a new `.mcp.json` at the plugin root**

A new `.mcp.json` should be created at a plugin's root when the `mcpServers` field in `plugin.json` exists but refers to nothing except bundled servers, which are files with the `.mcpb` extension. The new file then receives the MCP configuration being added. The rule is one of the instructions for finding the config file in the cowork-plugin-customizer skill, part of Anthropic's cowork-plugin-management plugin.